Reviewing a new deployment for a bike-share fleet dashboard, a site reliability engineer asks one question: can anything the agent writes execute on the same machine process that serves the API? The team says no, because they never switched on any such feature.

For self-hosted Claude Managed Agents, where you run the server as well as the sandboxes, the answer is yes. With dynamic workflows, agents write scripts, and those scripts run in your server's own process, outside any sandbox. Nobody has to opt in, since workflows are on by default.

The containers or pods around the workers, the programs that run the agent's shell and file tools, therefore do not contain workflow scripts. The engineer should add a review of how workflows run on the server to the launch checklist, and treat the server process as a place where agent-written code executes.